**Q: I set `{"type": "ephemeral"}` on my Claude system prompt and figured it would stay cached for the rest of the day. Am I wrong?**

You are. In the Claude API, a prompt cache entry marked with `"cache_control": {"type": "ephemeral"}` has a default TTL (time-to-live, meaning how long the entry is kept) of 5 minutes. That default applies when the marker has no `ttl` key, as in this system prompt for the Python SDK:

```python
system = [{
    "type": "text",
    "text": "You are an expert on this large document...",
    "cache_control": {"type": "ephemeral"}  # default TTL is 5 minutes
}]
```

A longer lifetime has to be requested explicitly. Writing the marker as `"cache_control": {"type": "ephemeral", "ttl": "1h"}` on the content block sets a TTL of 1 hour.